Requests that your company sends to the Claude API for itself need no per-customer attribution. Traffic sent on behalf of outside customers can be a different matter. If a customer gets zero data retention (ZDR) from you on certain models, or reaches an Anthropic program such as the Cyber Verification Program through your platform, you must create a user profile for that customer, the Claude Platform record that separates their requests from everyone else's. For the remaining customers, the obligation exists when Anthropic has told you that your platform must use user profiles.